**Managed Agents and self-hosted sandboxes: platform support**

Managed Agents is in beta on the first-party Claude API, Claude Platform on AWS and Amazon Bedrock. The Bedrock version uses a different SDK client and has fewer features. Google Cloud Vertex AI and Microsoft Foundry do not support Managed Agents. Self-hosted sandboxes reach fewer platforms: they are in beta on the Claude API and Claude Platform on AWS only.